**Adding live web lookups to an existing RAG setup**

A team runs a RAG (Retrieval-Augmented Generation) assistant on the Claude API and has never turned on citations for the passages it supplies. Later it decides Claude should also consult current web content, so it enables the web search tool. That change requires a second one. With web search active in a request, citations have to be enabled on every `search_result` block, the block type that holds the supplied passages. Because citations are disabled by default, the team must add `"citations": {"enabled": true}` explicitly to each block.